**Secure database and tooling access with control over audit logging**

Connecting Claude to development tools and databases doesn't require an enterprise to give up control of authentication, authorization or audit logging. Companies keep complete control of all three by running the connection through a Model Context Protocol (MCP) server on the user's machine, installed in Claude Desktop. Such a locally running, installable package is called a desktop extension.